**I assumed the MCP tunnel server cert lasts ten years like the CA. True? And is signing it the final step?**

No on both counts. In the manual Docker Compose install of MCP tunnels on Claude Platform (research preview), the CA uses `-days 3650`, but the server certificate is signed for 90 days. The first command below creates the key and certificate signing request (CSR). The second signs it with your CA, applying the extensions you wrote to `data/tls.ext`.

```bash
openssl req -newkey rsa:2048 -nodes \
  -keyout data/tls.key -out /tmp/server.csr \
  -subj "/CN=${TUNNEL_DOMAIN}"
openssl x509 -req -in /tmp/server.csr \
  -CA data/ca.crt -CAkey data/ca.key -CAcreateserial \
  -out data/tls.crt -days 90 \
  -extfile data/tls.ext

chmod 644 data/tls.key
```

The `chmod` is needed because the proxy container runs as non-root UID 65532 and can't open a host-owned file on the bind mount without the world-read bit.